What happens when a flight search returns nothing affordable? The team behind a school-trip budgeting agent wants Claude to reconsider at that moment, and they are comparing the Claude API's thinking types to see which one can reason after a tool has answered.

Adaptive thinking fits. It appears before the first tool call when the request calls for it, and after a tool result when the result calls for it. This is true on every model that has adaptive thinking. Neither position is guaranteed, so a simple result may be followed by no `thinking` block.

Extended thinking, which is deprecated, follows a different pattern. It always appears before the first call, but it appears after a tool result only with a beta. An agent that must react to surprising results mid-loop gets that from adaptive thinking, whereas extended thinking needs the beta for it.